**Compatibility sheet: Claude Managed Agents platforms, models and conditions**

**Status.** Beta on every platform, with the beta header `managed-agents-2026-04-01`.

| Platform | What to check first |
| --- | --- |
| Claude API | The credential your application uses should reach one workspace |
| Claude Platform on AWS | Offered in beta, like the others |
| Amazon Bedrock | Some security settings are missing or have other defaults; AWS's "Security and IAM roles for Claude Managed Agents" covers what you secure there |
| Claude Models on Google Cloud (Anthropic managed) | Learn how access through Google Cloud IAM works before you count on workspaces to limit access |

**Supported models, by family.**

- Fable: `claude-fable-5-2`, `claude-fable-5-1`, `claude-fable-5`
- Mythos: `claude-mythos-5-2`, `claude-mythos-5-1`, `claude-mythos-5`, `claude-mythos-preview`
- Opus: `claude-opus-5-6`, `claude-opus-5-5`, `claude-opus-5`, `claude-opus-4-8`, `claude-opus-4-7`, `claude-opus-4-6`, `claude-opus-4-5-20251101`
- Sonnet: `claude-sonnet-5-6`, `claude-sonnet-5-5`, `claude-sonnet-5`, `claude-sonnet-4-6`
- Haiku: `claude-haiku-5-5`, `claude-haiku-4-5-20251001`

**Authentication.** The preferred way for an application to authenticate to the Claude API is a Workload Identity Federation rule that is enabled in a single workspace. Where that cannot be arranged, use an API key scoped to one workspace.

**Data retention.** Zero data retention (ZDR) does not cover Managed Agents, apart from self-hosted Managed Agents under Legacy ZDR. Sessions hold state, and a transcript stays until you delete its session. Keep the events you care about in your own logs, and remove sessions once you are done with them.